**Working with a single external key by ID in Go**

Given an external key's ID, a program using the Anthropic Go SDK (anthropic-sdk-go) can read, modify or delete that key at /v1/organizations/external_keys/{external_key_id}. Reading uses GET and modifying uses POST, and both produce an `*anthropic.ExternalKey`. Deleting uses DELETE and produces an `*anthropic.OrganizationExternalKeyDeleteResponse`. Only the modification carries a body. These operations are named `Get`, `Update` and `Delete` on `client.Organization.ExternalKeys`.

```go
// Signatures
client.Organization.ExternalKeys.Get(ctx context.Context, externalKeyID string) (*anthropic.ExternalKey, error)
client.Organization.ExternalKeys.Update(ctx context.Context, externalKeyID string, body anthropic.OrganizationExternalKeyUpdateParams) (*anthropic.ExternalKey, error)
client.Organization.ExternalKeys.Delete(ctx context.Context, externalKeyID string) (*anthropic.OrganizationExternalKeyDeleteResponse, error)
```